Whatagraph Marketing is a plugin listed in the Claude marketplace. It provides marketing playbooks that run on a user's own Whatagraph data for Google Ads, Meta, GA4 (Google Analytics 4), LinkedIn, TikTok and more. According to its listing, the plugin covers daily checks, pacing, weekly reports, tracking checks, a sweep across every client, live shareable reports, scheduled checks and approved campaign edits.